A product designer is sketching a tool in which users type a request and wait while an app is built. She suspects slow output would spoil the experience and asks whether hosting speed mattered to anyone who has shipped such a product. It mattered to Spring.new, a platform for building business applications from natural language prompts. Anthropic's customer story says infrastructure performance influenced the company's choice of Claude on Google Cloud's Vertex AI. Samuel Stankiewicz, Spring.new's CTO, noted that "Vertex AI improves every day in terms of tokens per second. It's amazing." Tokens per second is the rate at which a model's output is produced. The story says this combination creates the responsive user experience essential for natural language-to-app workflows.